# Three kinds of depth in a Claude Code mod

"Too deeply nested" can mean three things for a mod, the Claude Code plugin type whose hooks module exports `register(on, options)`. The limits differ in size and in what they measure.

**Depth of source code: 2,000.** This counts scopes placed inside one another, such as functions, blocks, and loops. It's measured within one file of a hooks module.

**Depth of data: 28,000 levels, on v2.1.299 or later.** The limit covers values that a mod passes or returns, and the message in each case contains `nesting deeper than 28000 levels is not supported`.

| Value | Exempt hooks | Result past the limit |
| :- | :- | :- |
| Arguments of a mods API (`$`) call | None listed | The call rejects |
| Changed event passed to `next` | `ui.render` and async generator hooks, such as one on `turn.step` | `next` rejects |
| A hook's return value | `ui.render`, `ui.resolve`, and async generator hooks | The result is refused and a notice reports it |

**Depth of a drawn tree: 32 and 100.** A tree is the set of elements that a `ui.render` hook returns, and it's held to much smaller numbers. Elements may nest 32 levels below the root, and a deeper tree isn't drawn. From v2.1.326, Claude Code also measures the tree with its prop values included. It refuses anything `nested more than 100 lists and objects deep` or with `more than 1000000 values once written out`. A tree with few element levels can therefore be refused because of one deeply nested prop. Text length is handled by cutting: the first 100,000 characters in the tree are drawn.